Suppose you have a custom Model Context Protocol (MCP) server that starts when you run `uv run main.py`, and you want Claude Code to know it as "documents". You place that name after `claude mcp add` and follow it with the start command, which produces this line:

```bash
claude mcp add documents uv run main.py
```

MCP servers extend what Claude can do by providing tools, prompts, and resources.